**Did HubSpot's developers notice any practical difference between Claude Sonnet 4 and Claude Sonnet 4.5?**

Francesco Signoretti, Engineering Lead on HubSpot's Developer Experience AI team, pointed to how the two models gathered information. "I've seen Claude Sonnet 4.5 asking for four pieces of information at the same time, whereas Claude Sonnet 4 was more sequential in the way it asked for information," he said. Signoretti added: "That allowed us to speed up the development process even further." The comparison is his own observation from HubSpot's engineering work, as quoted in the company's Claude case study.